`minItems` is the one array constraint that Claude structured outputs support, and only with the value 0 or 1. Any array constraint beyond that returns a 400 error. Numerical constraints, among them `minimum`, `maximum`, and `multipleOf`, return a 400 error as well. Most SDK helpers can transform a schema that uses unsupported constraints. JSON outputs and strict tools share these limits, and some rules differ on Claude 5.5 and earlier models. An accepted array looks like this:

```json
{ "type": "array", "items": { "type": "string" }, "minItems": 1 }
```